# Decision guide: which memory control to use in the Claude apps

The Claude apps offer memory controls at the level of the project and at the level of the single chat. A project here means a workspace of related chats with shared knowledge and instructions. The right control depends on how much should be kept apart.

**First, check that memory is available.** Free, Pro, Max, and Ultra accounts have it on by default on the web, Claude Desktop, and Claude Mobile. For people on Team and Enterprise plans, availability is the owners' decision.

**If project work should inform everyday chats,** change nothing. New memory from a project is stored with that project, and Claude can reference it in chats outside of projects as long as memory is turned on and the project's "Use account memory" setting has not been turned off.

**If a whole project should stand apart,** open the project's page, find **Memory**, and turn off "Use account memory." A novelist who wants a story's invented world kept out of ordinary chats would pick this option, because it makes the project's memory fully separate.

**If only one conversation should skip memory,** open the "+" menu and turn off "Memory." Timing matters: this has to happen before the first message is sent. The option works both inside and outside projects. A project chat that begins this way neither uses the project's memory nor adds to it, which suits a one-off brainstorm that should start fresh.